A graduate student building a landscape for a thesis chapter has found marketed drugs, early candidates and a few programs that were abandoned. He wants to know how much space each deserves.

The asset-comps synthesis phase in the anthropics/life-sciences GitHub repository sizes entries by competitor level (1 to 4) and status. A Level 3 or 4 competitor gets one bullet of 1-2 sentences if marketed, or one Pipeline table row if in development, giving mechanism, stage and the one point that matters. A Level 1 or 2 pipeline program gets a paragraph, 2-3 sentences if late-stage and 1-2 if early-stage, or its group's paragraph if it shares a group row in the Main rivals table, plus a Pipeline row. A withdrawn program, at any level, gets only a row in the Withdrawn/Failed table saying what happened, why, and the lessons for the drug being mapped.